**We've managed access in Terraform for years and like readable references. The names of Anthropic's built-in roles are fixed, so we can key our config on `display_name`, right?**

No, that name is not guaranteed to stay the same. In the `anthropic_rbac_role` data source of the Anthropic Terraform provider, `display_name` is the name of the RBAC (role-based access control) Role. For a built-in role, meaning one that Anthropic provisions, it is Anthropic's name for the access that the role grants. The provider's documentation warns: "Anthropic may change this name, so to keep a lasting reference to a role, store its `id`." Keep the role's `id` wherever the reference has to last, and read `display_name` when you want the role's current name.